A warehouse inventory assistant runs on Claude Haiku 4.5, and its developer must deploy it for clients who buy through AWS and Microsoft. He copied one model string into every deployment and now wonders if each platform expects that same string.

The ID for Claude Haiku 4.5 depends on the platform, so his configuration needs a lookup:

| Platform | Model ID |
| :-- | :-- |
| Amazon Bedrock | `anthropic.claude-haiku-4-5` |
| Amazon Bedrock, `bedrock-runtime` endpoint | `global.anthropic.claude-haiku-4-5-20251001-v1:0` |
| Claude Platform on AWS | `claude-haiku-4-5` |
| Microsoft Foundry | `claude-haiku-4-5` |

The `bedrock-runtime` endpoint is the one that serves the InvokeModel and Converse APIs, and it uses the long Bedrock-style ID. Claude Platform on AWS and Microsoft Foundry share the short, unprefixed string, while Amazon Bedrock adds the `anthropic.` prefix.